**What log message confirms that macOS blocked the PAC download for the sandbox in Claude Desktop on 3P?**

Search the app's logs for this text, where the ellipsis stands for the script's address:

```
PAC fetch from … refused: macOS requires https for this address (App Transport Security)
```

Claude Desktop on 3P writes it when macOS refuses to download the sandboxed shell's copy of the PAC (proxy auto-configuration) script from a plain `http://` address. The sandboxed shell is where commands such as `curl`, `pip`, and `npm` run during a task, and after this refusal it has no proxy even if the app window is proxied. Moving the script to an `https://` address fixes the problem.